After a week of document review, an in-house M&A lawyer still has three things to produce: a brief for the deal team, a contracts disclosure schedule, and a list of tasks before closing. She wants to know whether the review results carry over. In Anthropic's claude-for-legal corporate-legal plugin, the diligence-issue-extraction skill, which reads data-room documents and writes up issues, defines handoffs to other skills for each of these. Aggregated findings go to deal-team-summary and feed the deal team brief. Contract-level extractions go to material-contract-schedule and feed the disclosure schedule. Any finding that implies a discrete pre-closing action goes to closing-checklist, where it becomes a checklist item. As with all of the plugin's output, the results are drafts for attorney review.